**From embedder to RAG pipeline in four prompts**

To set up an embedder, a user can type "Create an embedder using OpenAI text-embedding-3-small". Storing a file in a new space takes "Create a memory space called 'project-docs' and ingest this file", and finding stored material takes "Search my memories for authentication error handling". For retrieval-augmented generation code, the prompt is "Write a Python RAG pipeline using the GoodMem SDK". All four are examples given for GoodMem, the AI agent memory plugin, on its Claude plugin marketplace page.